Entries in the Workload Identity Federation authentication history, a Claude Console page that records deny reasons for token exchange attempts, are informative even when absent. A request that fails with `400 invalid_request_error` never gets an entry, because Anthropic rejects it before confirming the federation rule's organization; its response message names the problem directly. A `401` that has no matching entry usually means Anthropic did not recognize the `federation_rule_id` sent to `POST /v1/oauth/token`.